**Q: I annotated the result of creating an organization webhook with the same type I use when I fetch one. A colleague says they're different in the Anthropic Python SDK. Who's right?**

Your colleague is. On the beta resource `client.beta.organization.webhooks`, `create(**params)` sends POST /v1/organizations/webhooks and returns a `BetaNewOrganizationWebhookEndpoint`. The other two calls return a `BetaOrganizationWebhookEndpoint`, without "New" in the name: `retrieve(webhook_endpoint_id)` sends GET /v1/organizations/webhooks/{webhook_endpoint_id}, and `update(webhook_endpoint_id, **params)` sends POST to /v1/organizations/webhooks/{webhook_endpoint_id}.

```python
# client is your Anthropic Python SDK client; params holds keyword arguments
# BetaNewOrganizationWebhookEndpoint
created = client.beta.organization.webhooks.create(**params)

# BetaOrganizationWebhookEndpoint
fetched = client.beta.organization.webhooks.retrieve(webhook_endpoint_id)
```

Existing webhook endpoints are identified by `webhook_endpoint_id` in both `retrieve` and `update`.